An agent that has halted doesn't necessarily take its tool work down with it. In a Claude Managed Agents session with async tools (beta), the short scripts the agent wrote to call tools usually remain open after the halt, so calls may still lack results. A refusal can bring the halt about, as can the budget (an amount in cents, where "500" is $5) and many errors. The term for this kind of halt is a "stop".